"Where does this ID go?" asks a comment in a ferry operator's booking-analysis service. Claude's script has paused to ask for passenger counts, and the response included this:

```json
"container": { "id": "container_xyz789", "expires_at": "2026-01-20T14:30:00Z" }
```

The developer is unsure whether sending it back is optional. With programmatic tool calling on the Claude API, in which Claude calls tools from code running in a code execution container, it is mandatory while a call is pending: the API rejects a continuation that has pending programmatic tool calls but no container ID. In the Python SDK it is a top-level argument:

```python
response = client.messages.create(
    model="claude-opus-5-6",
    max_tokens=4096,
    container="container_xyz789",
    messages=messages,  # full history plus the tool_result message
    tools=tools,  # same array as the original request
)
```

`expires_at` is not the deadline for replying. The pending call times out after about 4 minutes and raises a `TimeoutError` inside the code. The feature needs `code_execution_20260120` or later.